Hitting a usage limit isn't a requirement for restoring usage in Claude, so a person who still has some allowance left may refill it early. There is no way to reverse the choice after confirming it. Both points apply to the limit reset, the occasional offer for eligible Claude plans that is used by clicking "Reset for free."